`memory_store_id` and `memory_id` are the two path parameters of Retrieve a Memory, a beta endpoint of the Claude API. Both are strings. `memory_store_id` identifies the memory store that holds the memory and has the form `memstore_...`. `memory_id` identifies the memory to retrieve, a text document inside that store, and has the form `mem_...`. They appear in the route in that order:

```
GET /v1/memory_stores/{memory_store_id}/memories/{memory_id}
```